Priya manages a community theater. Each season she talks through the production plan with Claude, pastes the answer into a word processor, emails it to the stage manager, and pastes it back into the chat whenever she wants a revision.

Claude Docs removes that shuttling. It is a feature for writing living documents with Claude and with the people she works with. When Priya asks for a doc in a conversation, Claude asks clarifying questions up front, drafts the doc in front of her, and leaves comments explaining its choices. She can then edit the text herself, ask Claude for the next pass, and share the doc by link, all without moving the plan into another tool.

Claude Docs is available on Free, Pro, Max, Ultra, Team, and Enterprise plans. On Enterprise plans, it turns on by default on October 15, 2026.